**Named config entries in an MCP toolset**

Within an agent's MCP toolset, the set of tools it takes from an MCP server, Terraform lists config entries that each carry a String `name`, a Boolean `enabled` flag and a `permission_policy` governing tool execution. These three values are read-only. The beta Anthropic Terraform provider returns them through its `anthropic_beta_agents` data source, in the list called `configs`.

```
items.tools.mcp_toolset.configs.name
items.tools.mcp_toolset.configs.enabled
items.tools.mcp_toolset.configs.permission_policy
```